**SDK Beta milestone for MCP Tier 1 SDKs**

SDK Beta is a milestone in the Model Context Protocol (MCP) release cycle set by SEP-3398, a process proposal accepted 2026-10-14. It falls 1.5 months before a specification release. At that point, SDKs ranked Tier 1 under the MCP SDK tiering policy publish beta versions that support the frozen specification scope. Client and server developers then have half a month to report issues before hard freeze. Each beta's release notes identify four things: the target specification release, the available functionality, known gaps, and where to report feedback.